A stored conversation in a screenwriting tool on Claude Sonnet 5.6 is stuck. A cleanup script reworded one early scene, and each new request fails with a 400, `Invalid signature in thinking block`. The developer wants to rescue the session without losing the draft.

A one-time recovery works on the Claude API: remove the thinking block that the error names, along with every thinking block after it, and retry. If the history holds `role: "system"` messages or two same-role messages in a row, every thinking block has to go. Text and tool calls stay in place, so the draft survives.

The alternative is `prefix_mismatch_behavior: "drop_block"`. It works only with thinking on, so it is unavailable with Claude Sonnet 5.5's `between_tools` setting. After recovery, the transcript should stay append-only.